Turbine readings pile up quickly at a wind farm, and a year's export comes to about 9 GB. An engineer building a maintenance dashboard wants Claude to analyze the data by running scripts, and she needs to know what machine those scripts will get.

The Claude API's code execution tool runs code in an isolated container on Anthropic's infrastructure. That container has 1 CPU, 5 GiB of RAM and 5 GiB of disk. It runs Python 3.11, with data science libraries such as pandas and numpy pre-installed.

Those figures shape her design. The full export is larger than the 5 GiB disk, so the dashboard should send smaller slices, such as one month or a few turbines at a time. Scripts should be valid Python 3.11 and plan on a single CPU, and whatever they load has to fit within 5 GiB of memory.